# Worked example: one invite and one seat in Claude Enterprise

Consider a Claude Enterprise organization whose plan draws members from a finite pool of purchased seats. One seat is free, and an administrator uses the Admin API to invite two new colleagues.

**First invite.** A call to `POST /v1/organizations/invites` sends Jane an invitation email. The invite reads `pending`, and the server assigns it an `expires_at` time. Although Jane has not accepted yet, the pending invite already consumes the free seat. The administrator did not pick that seat: the endpoint has no seat or tier parameter, and it draws from the lowest tier that has availability.

**Second invite.** The pool is now empty, so creating an invite for the second colleague fails with a 400 error. No additional seat is purchased on the organization's behalf.

**A typo turns up.** Jane's address was entered incorrectly. The way to change the email address or role of a pending invitation is to withdraw it and create a new one. The administrator calls `DELETE /v1/organizations/invites/{invite_id}`, which is possible because the invite is still `pending`, the only status that allows withdrawal. The seat returns to the pool, and the corrected invite takes it.

**Two possible endings.** If Jane accepts, the invite reads `accepted` and she becomes a member. Removing her later would hand the seat back. If `expires_at` passes first, the invite reads `expired`, which also frees the seat.

Accepting an invite is not the only way in. Where an organization has configured single sign-on, people can become members through it.